**How to compute a cost-versus-quality Pareto frontier for Claude API agent configurations**

This procedure follows the Python code in the Claude Cookbook notebook "Cost Optimization on the Claude API" (August 9, 2026), which evaluates an insurance-claims agent on ten claims.

1. Define each configuration by model, effort level and whether prompt caching is on.
2. Run repeated trials. The notebook runs two for every cached configuration and logs passes, request count, cost per task, cost per 10,000 tasks and the IDs of missed cases. Repeats matter because identical settings can score differently: cached Haiku went from 7/10 in one trial to 4/10 in the next.
3. Collapse the trials into one point per configuration, where `m` is the mean pass count and `c` is the mean cost per 10,000 tasks.
4. Sort cheapest first and keep a point only when it beats the best mean pass seen so far.

```python
# rows: [(label, trials)]; each trial has "correct" and "per_task"
pts = []
for label, trials in rows:
    ps = [t["correct"] for t in trials]
    pts.append(dict(
        s=label,
        m=sum(ps) / len(ps),
        c=sum(t["per_task"] for t in trials) / len(trials) * 10_000,
    ))

best = -1
for p in sorted(pts, key=lambda p: p["c"]):
    p["front"], best = p["m"] > best, max(best, p["m"])
```

The comparison is a strict `>`, so a costlier configuration that only ties the current best gets `front` set to `False`. Starting `best` at -1 guarantees that the cheapest point is kept.

The points marked `front` trace the Pareto frontier, the best mean pass rate obtainable at or below each cost. The rest are dominated: each costs more than some frontier point and scores no higher.